After each regatta, the secretary of a sailing club copies Claude's standings out of a chat reply and formats them into a document for the noticeboard. The volunteer who maintains the club's C# site would prefer to receive a finished file.

Agent Skills on the Claude API fit this job, and the C# SDK offers them on the non-beta `client.Messages.*` endpoint. The request combines two pieces. One is the code execution tool class `CodeExecutionTool20260521`. The other is a `ContainerParams` object whose `Skills` list holds `SkillParams` entries:

```csharp
new ContainerParams
{
    Skills = [new SkillParams { ... }]
}
```

The resulting file is fetched through the Files API. The site passes the file's id to `client.Files.Download(fileId)` and then calls `ReadAsStream()` on the response that comes back, which gives it the contents to save or serve to members.